**How does an MCP client decide whether a parameter header needs Base64, and does the order of checks matter?**

The order is mandated. SEP-2243 (Model Context Protocol, created 2026-02-04, Final) says clients on the Streamable HTTP transport MUST apply these rules in sequence when building an `Mcp-Param-{Name}` header, the header that mirrors a tool parameter:

1. Type conversion: turn the value into a string.
2. Whitespace check: a leading or trailing space or tab triggers Base64.
3. ASCII validation against 0x20-0x7E: non-ASCII characters trigger Base64, and a valid string moves to step 4.
4. Control character check: anything in 0x00-0x1F, or 0x7F, triggers Base64.

One extra case applies: plain ASCII that starts with `=?base64?` and ends with `?=` must be encoded too. Consult the current MCP specification for post-finalization changes.